**Flaky test: asserting that the first streamed block is thinking**

*Q: Our integration test calls `claude-opus-5-6` through the Python SDK with `thinking={"type": "adaptive", "display": "summarized"}` and asserts that block one has type `thinking`. It sometimes fails. Doesn't that setting guarantee a summary?*

No, the assertion is too strict. The thinking block is optional in a Claude API stream. Even with `display` set to `"summarized"`, Claude Opus 5.6 can skip thinking, and when it does the stream opens with text. That is normal behavior for streamed thinking summaries.

Have the test and the production code accept either order by reading the type of each block as it starts:

```python
for event in stream:
    if event.type == "content_block_start":
        print(f"\n[{event.content_block.type}]")
```

A response may show `[thinking]` and then `[text]`, or `[text]` alone.